**A colleague told me Claude Haiku 3.5 is gone from the Claude API but that we can still reach it through a cloud provider. True?**

Not through Amazon Bedrock or Claude Models on Google Cloud (Google managed). Claude Haiku 3.5 is retired on both of those platforms as well as on the Claude API, and the same holds for Claude Haiku 3. Moving your traffic among those three platforms won't bring either model back. To stay on a Haiku model, you can migrate to Claude Haiku 5.5. For Messages API code, that means making all the changes required when coming from Claude Haiku 4.5, followed by additional ones for the older models, such as updating tool versions and handling more stop reasons.